A populated `recommended_model` on a refused response points to a capacity problem in server-side fallback, the Claude API beta (`server-side-fallback-2026-07-01`) that retries refusals on another model. The model named there was rate limited or overloaded, and the refusal came back to the caller. There are two fixes: send the request directly to the named model, or raise the rate limits for that model.